Retrying a BigQuery REST request without producing duplicates depends on which method is called. The synchronous `jobs.query` is not idempotent. The streaming `insertAll` is not either; its per-row `insertId` offers deduplication on a best-effort basis only. A job submission is idempotent if the caller provides `jobReference.jobId`, since repeating that ID hands back the job already created. That conditional guarantee belongs to `jobs.insert`, as explained in the bigquery plugin's bigquery-api skill from anthropics/claude-tag-plugins.